Mid-season, the rules committee of an amateur sports league is rewriting the uploaded rulebook that a match-report agent relies on. The developer's workaround for keeping this season's wording has been to upload a duplicate copy under another name.

Claude Managed Agents (beta, header `managed-agents-2026-04-01`) handles this with the optional `version` field (`Version` in C# and Go) on each entry of the agent's `skills` array. A skill is a reusable, filesystem-based resource such as this rulebook. The field either pins a specific version or takes `latest`, and omitting it defaults to `latest`. These two Python entries are therefore equivalent:

```python
{"type": "custom", "skill_id": "skill_01AbCdEfGhIjKlMnOpQrStUv", "version": "latest"}
{"type": "custom", "skill_id": "skill_01AbCdEfGhIjKlMnOpQrStUv"}
```

To stay on this season's rules, the developer sets `version` to that specific version. The field applies to Anthropic pre-built skills as well as custom ones.